**We ruled out more advanced models for our Claude support chat because their latency is higher. Was that premature?**

It might have been. In some cases, streaming makes it possible to use more advanced models that have higher base latencies. Streaming means the customer receives the answer progressively, with each chunk of text displayed as it arrives, instead of waiting for the whole response to be generated. That progressive display mitigates the impact of longer processing times, so the extra latency weighs less on the customer's experience. This holds in some cases and is not a guarantee for every chatbot. If your decision was based on a chat that showed nothing until the reply was complete, the Anthropic Streaming API gives you a reason to reconsider.